**Someone asked for a bigger Claude Enterprise allowance. If my script writes the new number with `POST /v1/organizations/spend_limits`, does that count as approving them?**

No. That Spend Limits API call writes the per-user override, but the member's pending increase request is left untouched. To resolve the request and write the override in one call, use `POST /v1/organizations/spend_limit_increase_requests/{id}/approve`. In the Python SDK's `beta` namespace, pass the request ID and the new cap:

```python
client = anthropic.Anthropic()

increase_request = client.beta.organization.spend_limits.increase_requests.approve(
    "slir_01AbCdEfGhIjKlMnOpQrSt", amount="75000"
)

print(increase_request.status)
```

The `amount` is a decimal string in minor units such as cents. Both endpoints require an Enterprise Admin API key with the `write:spend_limits` scope, and they are available to Claude Enterprise organizations only.